**Wrapping a token path in `IdentityTokenFile` (Python)**

`IdentityTokenFile`, imported from `anthropic`, takes the path of an EKS projected service-account token. Pass it as `identity_token_provider` to `WorkloadIdentityCredentials`, and the Python SDK reads the token from that file and handles both the Workload Identity Federation exchange and refresh. In the example Pod spec, `ANTHROPIC_IDENTITY_TOKEN_FILE` holds `/var/run/secrets/anthropic.com/token`.

```python
import os
import anthropic
from anthropic import IdentityTokenFile, WorkloadIdentityCredentials

client = anthropic.Anthropic(
    credentials=WorkloadIdentityCredentials(
        identity_token_provider=IdentityTokenFile(
            os.environ["ANTHROPIC_IDENTITY_TOKEN_FILE"]
        ),
        federation_rule_id=os.environ["ANTHROPIC_FEDERATION_RULE_ID"],
        organization_id=os.environ["ANTHROPIC_ORGANIZATION_ID"],
        service_account_id=os.environ["ANTHROPIC_SERVICE_ACCOUNT_ID"],
        workspace_id=os.environ.get("ANTHROPIC_WORKSPACE_ID"),
    ),
)
```